**Changing the destination of an `ant` request**

Sending a request from the `ant` CLI somewhere other than the default Claude API address takes a flag, and which flag depends on the platform. With Claude Models on Google Cloud (Anthropic managed), the URL goes in `--google-cloud-base-url` and the workspace in `--google-cloud-workspace-id`, alongside `--google-cloud-project` and `--google-cloud-location`. These stand in for `--workspace-id` and the general URL override. Outside that offering, the override is the global `--base-url` flag.